Yusuf, a release engineer, wants a memory update to go through only if the stored text is still the text he reviewed. Looking at the schema, he is puzzled that the same name appears twice.

In the Anthropic Terraform provider's `anthropic_beta_bedrock_memory` resource, the optional `precondition` attribute guards an update, and it is nested two levels deep. Inside `precondition` is a required attribute named `content_sha256`. Inside that is an optional string, also named `content_sha256`, at `precondition.content_sha256.content_sha256`. The string is the expected hash of the stored memory, written as 64 lowercase hexadecimal characters. Typically it is the `content_sha256` returned by a prior read or list call, so Yusuf takes the value from the read he did during review. Because the server applies no content normalization, he could also compute it as the SHA-256 of the UTF-8 content bytes.